**What runs on every query and what is prepared in advance**

Each time a user sends a question, an application can automatically embed that question, search a vector database for the closest chunk of text and pass the match to Claude in a prompt. The search is possible because the documents were already split into chunks, converted into embeddings and stored before the question arrived. After that advance preparation, the pipeline pauses and waits for a user. This split between earlier preprocessing and per-query retrieval is how a retrieval-augmented generation (RAG) system works in the Claude Academy course on Claude with Google Cloud's Vertex AI.